**Cleaning up old invitations**

*Cron job idea: withdraw every Claude Enterprise invite older than a week through the Admin API, whatever its state. And can I set my own expiry date when I send one?*

Filter on status first, since only a `pending` invite can be withdrawn. Creating an invite sends the invitation email, and the invite reads as `pending` from then on. It turns `accepted` when the recipient accepts, or `expired` once its `expires_at` time passes. The server assigns `expires_at`.

Your job should call `DELETE /v1/organizations/invites/{invite_id}` for pending invites and skip the rest; the call needs the `write:members` scope. Withdrawal is also how you correct a pending invite. To change its email address or role, withdraw it and create a new one.